Workspaces in the Anthropic API Console include usage monitoring. Developers gain insight into API usage and costs broken down by workspace, where a workspace is a unique environment for organizing resources such as API keys. Anthropic's announcement of September 10, 2024 says that this breakdown makes it easier to track and optimize resource allocation.